**Q: Quick one: which two pieces do I need so Claude works on a CSV as a file rather than as prompt text?**

The Files API and the code execution tool. Upload the CSV through the Files API, then use the tool identified as `code_execution_20260120`.

This is the file approach that Anthropic set against in-context data on Claude Sonnet 5 and Claude Opus 5 on August 19, 2026, using 25 aggregate questions over a 1,862-row CSV. All configurations ran with thinking disabled, a 4,000-token output cap, and no prompt caching. For a sense of why the alternative matters, Claude Sonnet 5 answered only about 7 of the 25 questions correctly when the rows sat in the prompt itself.